The `ant` CLI and the Anthropic SDKs (Python, TypeScript, C#, Go, Java, PHP, Ruby and Rust) send your credential and the `anthropic-version` header for you during customer-owned storage setup on Google Cloud Storage, part of Claude Platform's Enterprise Frontier Safeguards beta. On External Storage requests they also add `anthropic-beta: efs-2026-10-01`. In the Admin API, an External Storage is Anthropic's record of your bucket, not the bucket itself. One exception applies: workspace requests that set `inference_data_privacy` don't get the beta header unless you pass the value.